**Q: This one has me stumped. I request a Zoom token, get it back, use it a second later, and I'm told "Token expired". How can a brand-new token be expired?**

Check your server's clock. According to the OAuth token lifecycle guide in the partner-built Zoom plugin, kept in Anthropic's knowledge-work-plugins GitHub repository, a "Token expired" error immediately after obtaining a token is caused by an incorrect server clock. A Zoom access token has a lifetime of 1 hour, so one issued moments ago has not reached the end of it. The guide's solution is to sync the server time, and it gives this command as the example:

```bash
sudo ntpdate -s time.nist.gov
```